It is late on Friday, and an engineer at a concert-venue booking site is midway through connecting the company's Google Cloud project to its Anthropic organization. The project owner has just messaged that the setup finished. The engineer would like to close the office desktop and wrap up from a home laptop.

First, he should click **I've granted access** in the Verification Portal. That button follows the step of linking a cloud account in which the cloud admin grants Anthropic verification access. From that click on, the portal saves the linking attempt, but only in that browser. The home laptop will not have it. He can finish now, or return on Monday to the same browser on the desktop. What remains is short: say what the project is used for if the portal asks, click **Verify**, follow any further prompts, and click **Done**.